Every API call made during an automated tool loop gets its own event stream in C#, and those streams are delivered as an async sequence of async sequences. That layout lets code mark the boundary between calls, for example by writing a line break after the inner loop finishes. In Claude's C# SDK the sequence comes from the beta tool runner: create it with `client.Beta.Messages.ToolRunner(new MessageCreateParams {...}, [tools])`, then request the nested streams with `runner.Streaming()`.

```csharp
await foreach (var stream in runner.Streaming())
{
    await foreach (var streamEvent in stream)
    {
        // process one event from this API call
    }
    Console.WriteLine();
}
```